Before starting a new subagent or classification project, an engineer may want to confirm that the chosen model is in active status. Anthropic assigns each Claude model a lifecycle status, published with its retirement commitments under Model deprecations. For the model with the fastest comparative latency in the current lineup, released October 7, 2026, the entry reads "Active (latest)". That model is Claude Haiku 5.5, with the ID `claude-haiku-5-5`.